The `model` field in the JSON body names the Claude model in the Messages API example for Microsoft Foundry. Its value there is the plain model ID `claude-opus-5-5`. The Amazon Bedrock example writes the ID with a prefix, `anthropic.claude-opus-5-5`, but the Foundry request carries no `anthropic.` in front.

```json
{
  "max_tokens": 1024,
  "messages": [{"content": "Hello, world", "role": "user"}],
  "model": "claude-opus-5-5"
}
```